Hana maintains a tool that helps hobby gardeners look up planting advice online. She has heard that Anthropic's newer search tools keep web pages from flooding the model, and she wonders whether she has to write the cleanup step herself.

She does not. With dynamic filtering, which Anthropic released on February 17, 2026 alongside Claude Opus 4.6 and Claude Sonnet 4.6, the web search and web fetch tools automatically write and execute code to post-process query results. The order of steps is what changes. Before, the model reasoned over full HTML files. Now Claude filters the search results first, keeps only what is relevant, discards the rest, and then loads what remains into context, the text the model works from. Anthropic built this because context pulled in from search is often irrelevant and lowers the quality of responses.